**What is left over when a session ends?**

A Claude Managed Agents session (beta) that runs in a self-hosted sandbox leaves data in several places. An inventory helps, because each item has its own rule for when it disappears.

**The transcript.** Sessions are stateful resources, and a transcript persists until you delete it. Managed Agents is not eligible for Zero Data Retention (ZDR), with one exception: self-hosted Managed Agents under Legacy ZDR.

**The memory store.** A memory store attached to the session is hosted by Anthropic, along with its version history. Running your own sandboxes does not relocate it to your infrastructure.

**The working copy.** While your worker, the process that serves the session, is active on it, a local copy of the attached store sits under `/mnt/memory/`, and the worker syncs changes back to the hosted store. Once finished with the session, the worker deletes this copy. A worker that exits before its teardown runs leaves the files on disk. Removing such leftovers is your task, as are the permissions on that path and the isolation of sessions that share a filesystem.

**Whatever your worker recorded.** Conversation content and tool outputs pass through the worker and stay in your environment. Anthropic has no view of how they are handled after delivery, so their lifetime depends on the retention, redaction and deletion that you implement.

As an example, take a session whose worker was stopped before teardown. The transcript is still stored until you delete it, Anthropic still hosts the memory store, a stale copy remains under `/mnt/memory/`, and any logs your worker wrote stay until your own rules remove them.